The controller of a landscaping company hears that her outside accountants want to look at the company's Ramp spending through an AI assistant. Her first question is whether the assistant could approve a bill, send a payment or change how a transaction is coded.

It cannot do any of those things through NumbersGame Ramp, the Claude marketplace plugin that lets accounting firms read a client's Ramp business next to its QuickBooks Online or Xero books. The plugin is read-only: it never creates, approves, pays or changes anything in Ramp. It also does not take over the movement of data into the ledger, because Ramp's own accounting sync keeps doing the syncing. If her accountants spot a bill awaiting approval, the plugin shows it to them, but the approval itself does not happen through the plugin.